Nadia teaches high-school history and has been redrawing the same timeline on a whiteboard every term, wishing students could click an event and explore it. She doesn't write code, and static slides haven't held anyone's attention.

Claude can build this for her from a written prompt. It makes interactive learning tools that let people engage with material directly, whether the subject is anatomy, chemistry diagrams or a historical timeline. Nadia describes the tool she wants in a conversation with Claude and gets something she can use.

How carefully she words the request matters, because the precision of the prompt shapes how sophisticated the result is. "Make a timeline" leaves most decisions open. A prompt that names the period, what a click should reveal and the look she wants gives Claude specifics to build from.